Dana leads the team building a warehouse-inventory assistant. She is not an organization admin, and she would rather not file a ticket to get her team's Claude traces flowing into the monitoring feed that the company already has.

That feed is an OpenTelemetry destination, the setting that tells the Claude API where to send spans. If its **Workspaces** option is **Selected**, meaning it covers only chosen workspaces, Dana may be able to act alone. Someone with the developer role in the organization and the Workspace Admin role in a workspace can add that workspace to a **Selected** destination or remove it.

On the Console's OpenTelemetry settings page, she sets the **Workspace** filter to her workspace, then opens the **More actions** menu in the destination's row.

Claude Platform on AWS works differently. Its Console has no Workspace Admin role, and the IAM policy determines who can add or remove a workspace.